Support staff at a social media scheduling tool want an admin badge showing whether Anthropic has limited or blocked a particular agency. One engineer suggests tracking it in a spreadsheet and also sending the status when registering new agencies.

The agency's Claude API user profile, the record that identifies one end customer to Anthropic, already carries this. `enforcement_status` and `enforcement_actions` show the restrictions or bans that Anthropic has open on that profile, so the badge can read from them.

A third field, `programs`, is different. It gives the end customer's status in each Anthropic program that the API reports, such as the Cyber Verification Program, and attribution doesn't use it.

Anthropic sets `programs`, `enforcement_status` and `enforcement_actions` itself. Leave all three out of the `POST /v1/user_profiles` request that creates a profile.